Holding every Claude Office add-in user to the "Ask before edits" permission mode takes one entry in the admin's list of locked features. It prevents switching on "Accept all edits" or "Skip all permissions", and it returns users who had already chosen either mode to "Ask before edits". "Always allow" decisions for connectors (MCP servers) carry on unchanged. The entry is the slug `permission_mode.accept_all_edits` in `disabled_features`:

```bash
disabled_features='permission_mode.accept_all_edits'
```